What can Terraform learn about an Anthropic plugin marketplace once it has read one? It gets the marketplace's `id` (prefixed `marketplace_`), its `name`, which never changes during the marketplace's lifetime, its RFC 3339 `created_at` time and its `owner`. It also gets `source`, `default_installation_preference` and three synchronization fields: `sync_status`, `last_sync_ended_at` and `last_sync_read_sha`. All of these are read-only attributes of `anthropic_beta_plugin_marketplace`, a data source of the Anthropic Terraform provider.

```hcl
data "anthropic_beta_plugin_marketplace" "team" {
  marketplace_id = "marketplace_..."
}

output "created" {
  value = data.anthropic_beta_plugin_marketplace.team.created_at
}
```